**Re-send, run tools, or stop**

Three outcomes follow each response when an executor model works with Claude's advisor tool (beta). If a server-side call is still pending, the application appends the assistant content and sends the request again so the API can finish it. If the executor asked for client tools, the application runs them and returns the results. In every other case, such as a finished turn or a `max_tokens` cutoff that needs separate handling, the loop ends.

```python
if response.stop_reason == "pause_turn":
    continue
if response.stop_reason != "tool_use":
    break
```

The deciding field is `stop_reason`, and Anthropic's Python example bounds the whole loop with `MAX_TURNS = 10`.